"Building Effective AI Agents: Architecture Patterns and Implementation Frameworks", a guide from Anthropic, states that AI agents offer companies across industries the potential to scale operations "in ways current automation could never deliver". It names three such ways. One is open-ended problem-solving, another is dynamic decision-making, and the last is complex multistep processes where the path forward isn't predetermined. Anthropic describes this as a potential that agents offer.